Procurement at a ferry operator has settled on Microsoft Foundry hosted on Azure, with Amazon Bedrock as a fallback. The developer of its crew-rostering tool needs a Claude model that takes a hand-picked reasoning allowance on both.

That allowance is extended thinking, which the Messages API enables with `thinking.type: "enabled"` and `budget_tokens`. On these two platforms, a single model is listed as available: Claude Haiku 4.5. Claude Opus 4.5, Claude Opus 4.6, Claude Sonnet 4.6 and Claude Mythos Preview aren't listed for the feature on either.

Similar names can mislead here. Amazon Bedrock (bedrock-runtime) and Microsoft Foundry hosted on Anthropic are separate entries with longer model lists. The developer should therefore choose Claude Haiku 4.5, with a budget of at least 1,024 tokens and less than `max_tokens`. Extended thinking is a legacy feature, and adaptive thinking is the recommended alternative on models that accept it.